Glaze recipes at a pottery supply shop need exact chemistry, so the developer of its formulation helper wants Claude to run real calculations instead of estimating. The shop uses Claude in Microsoft Foundry, and nothing is deployed yet.

The feature that fits is code execution, and it settles the hosting question. Foundry offers two hosting options: Hosted on Azure and Hosted on Anthropic. Code execution, Agent Skills, programmatic tool calling, and the Files API work only on deployments hosted on Anthropic. An Azure-hosted deployment answers such requests with `400 Bad Request` by design.

In the new Foundry portal, select **Deploy**, then **Custom settings**. Expand **Model version settings** and pick the version labeled for Anthropic hosting from the **Model version** dropdown. Avoid **Default settings** here, since it configures Hosted on Azure for any model offered under both options.